**Seeing what an agent wrote to a file (TypeScript Agent SDK)**

An application built on `@anthropic-ai/claude-agent-sdk` can learn what Claude wrote by reading the result of the `Write` tool. A `type` of `"create"` or `"update"` gives the kind of write, `filePath` and `content` describe the file, and `originalFile` is a string or null. Each hunk in `structuredPatch` has `oldStart`, `oldLines`, `newStart`, `newLines` and `lines`. An optional `gitDiff` object holds `filename`, `status` (`"modified"` or `"added"`), `additions`, `deletions`, `changes`, `patch` and an optional `repository`. A `userModified` boolean may appear as well. The type that gathers these fields is `FileWriteOutput`.